Since December 17, 2026, Claude Desktop versions 4.16336.0 and later have paid no attention to one older admin setting in third-party (3P) deployments, whose replacement is `desktopHome`. On 2026-12-22, v19.56994.1 took the older key out altogether and flagged the removal as a breaking change. The key in question is `chatAdvancedFileAnalysisEnabled`.